**Prompt caching when thinking is used**

Prompt caching on Claude Platform interacts with thinking, Claude's reasoning before it answers: with thinking in use, certain things invalidate the prompt cache. Anthropic's reference on thinking context and caching describes what they are. Breakpoint placement also has a rule. A `cache_control` breakpoint on a thinking block returns a 400 error:

```text
messages.{i}.content.{j}.thinking.cache_control: Extra inputs are not permitted
```

Put `cache_control` on a later block, and the thinking before it is cached with it.